# Dropping the sleep loop from a launch script

A volunteer who runs agents for a genealogy society's record-transcription site wrote an upgrade script that starts containers, sleeps for five minutes and hopes the server is ready. On self-hosted Claude Managed Agents with Docker Compose, the guesswork is unnecessary.

After the old stack has been stopped, one line builds and starts the new one:

```bash
cd "<new-directory>" && docker compose up --build -d
```

Here `<new-directory>` is the full path of the new archive's `compose` directory. The command waits until the server is healthy, so a fixed delay adds nothing.

The new release does its work in two stages: it migrates the database, meaning it changes the schema, and then it starts the server. Once the command returns, start a session and ask the agent to run a command before letting clients send messages again.